A single differing character between a bootstrap response and the registry makes Claude Desktop (4.4212.0 or later, Windows) refuse a per-user OpenSSH client path, and a path delivered by an admin console organization is refused whether or not the registry agrees. In the bootstrap JSON, backslashes are doubled, and the path and `sshTransport` go to Windows devices alone. The value that the response is compared with is `sshClientPath` in machine policy, which has to be a `REG_SZ` string with `%LOCALAPPDATA%\` left unexpanded.